**Building an event handler in C# for Claude Managed Agents. Do server-closed calls all arrive as one event type?**

No, there are three. In a session with async tools (beta, header `managed-agents-2026-04-01`), the agent's scripts make the tool calls, and the server closes a call by writing an error result for it. The event type follows the kind of tool:

| Kind of call | Event that carries the result |
| --- | --- |
| Built-in tool | `agent.tool_result` |
| MCP tool | `agent.mcp_tool_result` |
| One of the agent's custom tools | `user.custom_tool_result` |

In each case `is_error` is `true`. The C# and Go SDKs spell that field `IsError`, and the Java and PHP SDKs spell it `isError`. Your handler needs to cover all three events.